A procurement officer kept a note with her role and usual suppliers and pasted it at the top of every new chat in Claude Desktop, because her chats belonged to no project.

For third-party (3P) deployments, Claude Desktop v20.3155.1 (2026-12-24) added memory to chats outside projects, including chats begun earlier. Claude for Government was the exception and did not get it. The officer controls memory herself: she can turn it off in Settings, or turn it off for a new chat in that chat's + menu when she wants a blank start. An administrator who prefers memory outside Code to be off for everyone has two ways to do it. One is the Memory switch in Setup, new in that release. The other is to add `mcp__memory` to `disabledBuiltinTools`.